**Fixing "The allowed hosts can't include the token endpoint's host" in Claude Tag**

The Claude Tag error "The allowed hosts can't include the token endpoint's host" has two fixes, and either one is enough. The first is to put the authorization server's token endpoint on a different host from the APIs that Claude will call, for example `auth.example.com` for tokens and `api.example.com` for the APIs. The second is to use a token endpoint address with a folder of its own, like `/oauth2` here:

```text
https://auth.example.com/oauth2/token
```